**Reviewing everything Claude edited in one VS Code tab**

After an hour with Claude Code in VS Code, Ethan wants to look over all the edits before committing. He has been scrolling back through the chat and opening each mentioned file separately.

The Claude Code VS Code extension has a shorter route. Claude Code 2.1.334 (December 1, 2026) added a count of changed lines in the chat header and a "Review Session Changes" command. Either one opens the files Claude edited in a session in one diff tab.

Two related changes arrived in that release. The "New Conversation" command was renamed "New Session", which is the name Ethan should look for when starting fresh. The limit on grouped sessions rose from 1,000 to 10,000 per project, with a notice when adding to a group would exceed it.